**Q: New to this. I have a Claude Code Remote Control session going on my laptop. How do I get into it from my tablet or phone?**

Once Remote Control is active for the session running on your laptop, you have three routes:

1. Open the URL that Claude Code displays in any browser. It takes you to claude.ai/code.
2. Scan the QR code shown with the URL to open it in the Claude app. If you started with `claude remote-control`, pressing spacebar in the terminal toggles the QR code on and off.
3. Go to claude.ai/code or the Claude app and find the session by name in the session list. In the mobile app, that list is in the Code tab.

Your laptop must stay on and the `claude` process must keep running, since the session executes there.